The `bedrock` package of the Anthropic Go SDK lets a Go program call Claude through Amazon Bedrock. It is fetched with `go get`:

```bash
go get github.com/anthropics/anthropic-sdk-go/bedrock
```

Anthropic's Go example for listing the models available on Bedrock uses a second dependency, AWS's Bedrock client, which has its own install command:

```bash
go get github.com/aws/aws-sdk-go-v2/service/bedrock
```